**Q: New to GitHub Actions here. What does the step for running Claude Code with the base action look like, and where do my instructions go?**

Add a step with `uses: anthropics/claude-code-base-action@beta`, which runs the Claude Code Base Action. Your task goes either directly in the `prompt` input or in a file whose path you give in the `prompt_file` input. For API key authentication, pass a secret to `anthropic_api_key`:

```yaml
- name: Run Claude Code with direct prompt
  uses: anthropics/claude-code-base-action@beta
  with:
    prompt: "Your prompt here"
    claude_args: '--allowedTools "Bash(git:*),Read,Glob,Grep"'
    anthropic_api_key: ${{ secrets.ANTHROPIC_API_KEY }}
```

To read the task from a file, replace the `prompt` line with `prompt_file: "/path/to/prompt.txt"`. The `claude_args` input in this example passes flags to the Claude CLI.